The head teaching assistant for a big lecture course is drawing up a list of staff headaches: slow marking, graders who disagree with the professor, no view of who is falling behind, stacks of static handouts, and worries about misuse.

Pensive's Claude-powered platform lists an instructor feature for each. AI-powered grading halves reviewing time, according to Pensive's Claude case study. Calibration systems align the AI's grading with the instructor's preferences. Classroom analytics give real-time visibility into student progress. Interactive PDF transformation converts static assignments into dynamic worksheets. Customizable AI policies enforce academic integrity standards. Pensive is a company that builds AI teaching assistants for higher education, and these five capabilities are what it offers on the instructor side of a course.